**My app config still has the workspace ID we've used all year. Now that EFS is set up, does anything in the app need to change?**

Yes, the workspace ID does, though not in production just yet. Enterprise Frontier Safeguards (EFS, in beta) on Claude Models on Google Cloud (Anthropic managed) applies to requests in a workspace where it's turned on, so requests need that new workspace's ID.

Begin by sending test requests that carry the new ID and contain no sensitive data. Production stays on your existing workspaces until 10 minutes after the first new object arrives under `safeguards-data/slab/` in your organization's folder of the bucket, and until the remaining setup checks pass. After the move, use the new workspace's ID in every request that EFS should cover, not just in the tests.